Limiting a Claude Managed Agents agent's web search to a fixed set of sites takes a list of domains; a result is returned only if its host matches one of them or is a subdomain of one. This allowlist and the blocklist `blocked_domains` are mutually exclusive, so a configuration uses one or the other. In the Anthropic Terraform provider's `anthropic_beta_agent` resource, the allowlist is the List of String at `tools.agent_toolset_20260401.configs.web_search.allowed_domains`.

```terraform
# example.com and its subdomains, such as docs.example.com
allowed_domains = ["example.com"]
```